Review trust is an option that Claude Code 2.1.329 added in VS Code, on a line above the message box that appears after the trust prompt is declined; it brings the prompt back without reloading the window. Down now stops at the last item of a permission prompt instead of wrapping to Yes. Command output was also changed to show hidden characters and control sequences other than plain colors as symbols, so Persian, Khmer, Lao, Sinhala and Malayalam text can look broken or out of order.